Despite its name, the `auto` permission policy in Claude Managed Agents does not let every tool call run unprompted. Under `auto`, a call can pause for approval, and the application's event loop, the code that streams the session's events, supplies the answer. Two rules govern that answer. A run that nobody is watching gets `deny`. Replying `allow` to every paused call is never acceptable, whether or not a person is present. In the Ruby SDK, where Managed Agents calls sit under `client.beta`, a paused call appears as a tool-use event whose `evaluated_permission` is `:ask`.